A freelance developer keeps adding paragraphs to a client's prompt, assuming that more instruction yields better results. Anthropic's buying agent team tested that kind of choice. Carl Johnson, a sales development leader at Anthropic, wrote on September 30, 2026 that the team experimented with prompts of varying length, complexity and structure for the agent, a sales chat built on Claude Managed Agents (beta), and found that "less is more" worked best. His explanation was that models at the time of writing could understand complex, nuanced goals and work backwards from them. In practice, he said, this meant getting out of Claude's way by giving it the knowledge and context it needs to succeed, such as what seat-based pricing covers or when billing cycles run.